While testing an npm install on a Linux machine, a systems engineer at a public health agency runs a diagnostic and sees that automatic updates are still switched on. He expected them to be off.

On a device being set up for Claude for Government, where the Claude Code command-line tool is in early access, this result points to a deployment problem. When `claude doctor`, run before sign-in on the standard installer or an npm install, reports auto-updates as enabled, the `env` block of the managed settings did not reach Claude Code. That block holds environment variables such as `CLAUDE_CODE_DISABLE_NONESSENTIAL_TRAFFIC`, which a working setup names as the reason that auto-updates are disabled.

The engineer compares the deployed file, on Linux `/etc/claude-code/managed-settings.json`, with Anthropic's sample managed settings for Claude for Government, corrects any differences, and restarts Claude Code.